**Beginner question, sorry! My app starts a session and later adds resources to it, swaps them and removes them. Which permissions does that touch on Claude Models on Google Cloud (Anthropic managed)?**

It touches two Google Cloud IAM permissions. Starting the session with `POST /v1/sessions` needs `sessions.create`, which covers no other route. Every change to the session's resources needs `sessions.update`:

```
POST   /v1/sessions/{session_id}/resources                 add
POST   /v1/sessions/{session_id}/resources/{resource_id}   change
DELETE /v1/sessions/{session_id}/resources/{resource_id}   remove
```

`sessions.delete` plays no part in removing a resource. It authorizes only `DELETE /v1/sessions/{session_id}`, which deletes the session itself. `roles/claude.user` and `roles/claude.admin` hold all three permissions, while `roles/claude.viewer` can only read resources, through `sessions.get`.